**Getting this 400 from the Claude API since we enabled HIPAA readiness. Fix?**

```json
{
  "type": "error",
  "error": {
    "type": "invalid_request_error",
    "message": "The requested features are not available for HIPAA-configured organizations: code_execution."
  }
}
```

Your request includes a feature that isn't eligible under HIPAA readiness, and the message names what the API refused, here `code_execution`. Remove every named feature from the request and retry. If the workload needs the feature and doesn't require HIPAA readiness, run it in a separate organization. A different workspace in the same organization won't help, because HIPAA readiness is enforced at the organization level.